The CA certificate of an MCP tunnel is the public certificate authority certificate that Anthropic checks the gateway against. When Anthropic terminates the inner TLS session, it verifies the gateway's server certificate against this CA. In the Claude Admin API, the certificate is registered with the beta endpoint `POST /v1/organizations/tunnels/{tunnel_id}/certificates`, which is deprecated and superseded by `/v1/tunnels` on the Claude API.